**Q: Big refactor, many files. I want Claude Code's plan first, no edits. How do I phrase it?**

Ask for a plan, ask for the list of affected files, and say explicitly that nothing should be edited yet. The Claude Code prompt library's example for planning a multi-file change before touching code is:

```
plan how to refactor the payment module to support multiple currencies. list the files you would change, but don't edit anything yet
```

The first sentence names the goal. The second, `list the files you would change, but don't edit anything yet`, is the part to reuse: it requests the scope of the change and tells Claude Code to hold off on modifying code. Replace the payment module and currency goal with your own refactor.